A platform engineer browsing Anthropic's GitHub repository anthropics/oncall-kit, the On-Call Kit, opens a file that reads like a chat log from an outage and wonders whether she can cite it in a talk as something that happened. She cannot. The file, `test-fixtures/corpus/threads/INC-2015.md`, carries the heading "INC-2015 — 2026-05-23 (FICTIONAL — test fixture)", so its person, date and details describe no real incident.

The invented thread follows an incident from start to finish. A bot named alerts-bot reports `mq-depth` firing at 11:17. Priya Shah takes it, checks the `mq.depth` panel, runs `grep 'lease\|lock' coordinator.log`, and looks for a deploy that touched the coordinator. She names the root cause as upstream CI slowdown backpressure, records the fix as "waited; tuned batch size", and resolves it at +33m with metrics back to baseline. The engineer can show it only as made-up test data.